A corporate trainer is running the same agent contest for a morning group and an afternoon group, and the morning's names are still on the leaderboard at lunch. The runbook for Agent Battle, the Claude Managed Agents Minecraft workshop in Anthropic's anthropics/cwc-workshops repository, gives an order for changing cohorts, all in the host's admin panel at `/admin`.

If he wants the morning's results, he clicks **Download backup** first. He then clicks **Reset board**. Finally he re-opens the scoring window for the next group, since scores only count while that window is open.

The same **Reset board** button has a use before the first group arrives: if junk or test rows are sitting on the board ahead of the event, it clears them.